**I'm building a long-running assistant on the Claude API and assumed context editing was the default answer for keeping the conversation manageable. Is that the one to start with?**

Usually it isn't. Server-side compaction is the primary strategy for managing context in long-running conversations, and it fits most use cases.

Context editing, a beta feature that selectively clears specific content from conversation history, is meant for narrower situations where you need finer control over exactly what is removed. One example is an agent with heavy tool use, where you want old tool results cleared specifically. Another is a workflow where you want to decide how many thinking blocks from earlier assistant turns survive. If your need is simply to keep a long conversation going, start with server-side compaction.